**Oops, I dismissed the "Autocompact now defaults to 400k tokens" box in Claude Code without picking anything. What did that do, and can I still decide?**

Closing that one-time prompt changes no setting. That doesn't hold you at 1M, though: any native 1M model that is on `auto`, the default auto-compact window, compacts the conversation near 400K tokens. Current examples are the Fable models, Sonnet 5 and later, Haiku 5.5, and Opus 4.7 and later.

You can decide later, one model at a time. For the model you're using, this command selects the full window:

```text
/autocompact 1M
```

This one returns it to the window Anthropic tunes for that model:

```text
/autocompact auto
```

The same two commands change an earlier **Apply** or **Keep** answer.